**Q: Who should own self-hosted Claude Code inside a company, and what's the workload?**

Anthropic advises planning on a platform, developer experience or developer productivity team owning both setup and ongoing operation of Claude Code self-hosted environments, which were announced in public beta on August 6, 2026. The work centers on runners, the long-lived processes that pick up sessions and start a Claude Code process for each. It includes building and maintaining the runner image and updating runners. If the organization uses on-demand mode, the team also runs the orchestrator, which starts runners as sessions arrive and stops them when work finishes.